**Q: I want my Claude for Government log collector to validate event types against a fixed list and throw out anything else. Good idea?**

Don't reject unknown types. Anthropic may add new event types to the Claude for Government Compliance API over time, and a strict allowlist would discard those audit records once they start arriving. Have the collector forward an unfamiliar type to your SIEM like any other event. The names follow a dotted `resource.action` convention: in `user.signed_in` the resource is `user` and the action is `signed_in`, and `api_key.revoked` reads the same way. That pattern is a better thing to parse than a frozen list of names.